**When the Office add-in refuses authorization-server metadata**

Hosting a token endpoint on a different host or port from the rest of an authorization server causes the Claude add-ins for Excel, PowerPoint, Word, and Outlook to refuse the connector's OAuth metadata on a third-party platform. The authorization server must run on `https`, and four values must match its scheme, host, and port. Where the remote MCP server publishes the metadata itself, they must match the MCP server's origin. The four values are `issuer`, `authorization_endpoint`, `token_endpoint`, and `registration_endpoint`.